**Q: Which files do I end up with after the launch-your-agent interview?**

Anthropic's skill writes your Claude Managed Agents configuration to `./my-agent/`. The files include:

- `build-sheet.json`: every primitive decision with its rationale
- `agent.json` / `agent.yaml`: the agent config
- `environment.json`: packages and networking
- `outcome.md`: the rubric
- `kickoff.json`: the `user.define_outcome` (or `user.message`) event payload
- `deployment.json`: cron schedule and initial events, only for scheduled agents
- `launch.sh` / `LAUNCH.md`: the create calls in order

As objects are created, their real IDs accumulate in `IDS.env`: `AGENT_ID`, `AGENT_VERSION`, `ENV_ID`, `SESSION_ID`, `MEMSTORE_ID`, `VAULT_ID` and `DEPLOYMENT_ID`. The folder also holds `evals/`, an overview page and `NEXT-DIRECTIONS.md`.